**`cache_control` and cache TTL through the Claude apps gateway**

`cache_control` breakpoints are forwarded by the Claude apps gateway to every upstream, meaning each model provider the self-hosted gateway routes to, so standard prompt caching works. On gateway sessions the Claude Code CLI uses the 5-minute TTL (time to live) by default. The 1-hour TTL is opt-in and is requested by setting it in a gateway policy. Set it only if the upstreams offer the 1-hour TTL for every model the gateway serves, because a request fails if an upstream rejects the TTL.